A backend developer on the Claude Max plan spends her days with SQL, and she assumes a trained model works like her tables. To find out whether an old forum post of hers was used, she plans to ask Claude to look it up in its training material.

Anthropic describes its models differently. Models such as Claude do not store text like a database. Once they have been trained, they do not have access to the original training data and do not pull from it. Training teaches a model patterns and connections between words and content, so asking Claude to search its training material is not a lookup against stored records. If a Claude response does show her personal data, the route is to contact Anthropic with the prompt she used and details of the response.